# Which unpause request fits your platform?

Unpause Deployment, the beta endpoint that unpauses a Managed Agents deployment, ends in the same path everywhere: a POST to `/v1/deployments/{deployment_id}/unpause`. The host and the authentication differ by platform. All three example requests send `anthropic-version: 2026-10-21` and `anthropic-beta: managed-agents-2026-04-01`. Those two headers, like `anthropic-workspace-id`, are listed as optional for the endpoint.

**If you call the Claude API directly,** use `api.anthropic.com` with an API key as the bearer token and an empty body:

```bash
curl https://api.anthropic.com/v1/deployments/$DEPLOYMENT_ID/unpause \
    -X POST \
    -H 'Content-Length: 0' \
    -H 'anthropic-version: 2026-10-21' \
    -H 'anthropic-beta: managed-agents-2026-04-01' \
    -H "Authorization: Bearer $ANTHROPIC_API_KEY"
```

**If you use Claude Platform on AWS,** the host includes your region, the request is signed with AWS SigV4, and the workspace ID travels as a header alongside the session token:

```bash
curl https://aws-external-anthropic.$AWS_REGION.api.aws/v1/deployments/$DEPLOYMENT_ID/unpause \
    -X POST \
    -H 'anthropic-version: 2026-10-21' \
    -H 'anthropic-beta: managed-agents-2026-04-01' \
    --aws-sigv4 "aws:amz:$AWS_REGION:aws-external-anthropic" \
    --user "$AWS_ACCESS_KEY_ID:$AWS_SECRET_ACCESS_KEY" \
    -H "x-amz-security-token: $AWS_SESSION_TOKEN" \
    -H "anthropic-workspace-id: $ANTHROPIC_AWS_WORKSPACE_ID"
```

**If you use Google Cloud (Anthropic managed),** the project and the workspace ID are part of the URL, and the bearer token comes from `gcloud`:

```bash
curl https://claude.googleapis.com/v1/projects/$ANTHROPIC_GOOGLE_CLOUD_PROJECT/locations/global/workspaces/$ANTHROPIC_GOOGLE_CLOUD_WORKSPACE_ID/invoke/v1/deployments/$DEPLOYMENT_ID/unpause \
    -X POST \
    -H 'Content-Length: 0' \
    -H 'anthropic-version: 2026-10-21' \
    -H 'anthropic-beta: managed-agents-2026-04-01' \
    -H "Authorization: Bearer $(gcloud auth application-default print-access-token)"
```

| Platform | Authentication | Workspace ID in the example |
|---|---|---|
| Claude API | API key as bearer token | Not sent |
| Claude Platform on AWS | SigV4 signing | `anthropic-workspace-id` header |
| Google Cloud (Anthropic managed) | `gcloud` access token as bearer token | URL path |